Suppose a project calls the Claude API from a request builder, an agent loop and a batch job, and its owner asks for a cost audit without pointing to any path. All three call sites get audited, because the default is everywhere the project calls the API. Had the owner named a directory or particular files, the audit would be limited to them. The `/claude-api cost-optimize` workflow calls this boundary the scope and settles it in Step 0.